A connector that shows a region picker or any other form in Claude before it connects can't offer Claude as a sign-in option. Neither can one that isn't remote, one that doesn't have a single server address, or one whose **Authentication requirement** is anything other than **Always required**. These conditions belong to the listing requirement for signing in with Claude, which is in beta: the connector's listing has to be published and Verified, and the decision about which listings are Verified is Anthropic's.